**Stopping sandboxed commands from installing binaries or altering system configuration**

To prevent commands in Claude Code's sandbox from installing binaries or modifying system configuration, block writes to `/usr/local/bin` and `/etc`. Claude Code enforces the block at the OS sandbox boundary, so subprocesses that a sandboxed command starts are covered too. Add the two directories to the `sandbox.filesystem.denyWrite` array in `settings.json`:

```json
{
  "sandbox": {
    "filesystem": {
      "denyWrite": ["/etc", "/usr/local/bin"]
    }
  }
}
```